**`429`, `500`, and `503`: the three backoff statuses for revocation**

`429`, `500`, and `503` from the Claude Platform OAuth (beta) revocation endpoint share one remedy, a retry with backoff, but report different things. `429` says that your IP address produced too many failed requests. `500` says that `auth.claude.com` failed to process the request, and a recurring `500` should go to support or your Anthropic account team. `503` marks an unfinished request. Its retry carries the same parameters and a new client assertion, the short-lived JWT from your identity provider that authenticates your app.